A legal technology manager is preparing a pilot for her school's clinics. She has read that some features can work with outside systems, and she asks whether those connections come in the package or are hers to supply.

They are hers to supply. The README of Claude for Law School Clinics, a plugin in Anthropic's claude-for-legal repository, says that some features reference external integrations: document management, launch trackers, eDiscovery, case management and regulatory feeds. These are not bundled with the plugin.

What happens depends on her environment. If it has an MCP server for one of these systems, meaning the connector that gives the plugin access to it, the relevant features will use that server. Where there is none, the plugin falls back to file upload and manual workflows, so the pilot can go ahead with students uploading documents themselves.